**`claude: comments`, `advisory`, and omitted conditions in Claude Approvals**

Three choices in a Claude Approvals rule shape how it treats a GitHub pull request. `claude: comments` under `verdict` means Approvals doesn't post Claude's approval. `advisory: [claude/code_review]` keeps automatic Code Reviews. Leaving out both `if` and `override` means that no classifier's answer changes the rule.

```yaml
rules:
  - purpose: "A change takes one person who isn't an author."
    paths: ["**"]
    nested: inherit
    verdict:
      claude: comments
      seats: [{ count: 1, from: [humans, "!pr/authors"] }]
    advisory: [claude/code_review]
```